Between the older models Claude Instant 1.2 and Claude 3 Haiku, greater speed, performance and intelligence, along with vision capabilities and more recent training data, belonged to Claude 3 Haiku. That was the position of a reference answer in the Claude Cookbook's guide to retrieval augmented generation (RAG) as of July 2, 2024. A generated answer that implied Claude Instant 1.2 was the faster of the two contradicted it and was marked incorrect by the Claude 3.5 Sonnet judge.